Access to Claude through a cloud platform alone isn't enough to offer signing in with Claude (beta) to your users. The feature depends on an OAuth app, and the app needs an eligible organization to live in. If all your Claude usage goes through a cloud platform, set up an additional organization for the app in the Claude Console, on the first-party Claude API at `api.anthropic.com`.